**CMEK with Google Cloud KMS: what the setup involves**

Customer-managed encryption keys (CMEK) can be set up with Google Cloud KMS, Google Cloud's key management service. The work has three parts: create a Cloud KMS key, give Anthropic access to it, and put it to use. Three products accept the key: Claude Platform, Claude Enterprise, and Claude Models on Google Cloud (Anthropic managed). Claude Code can carry out the setup when given this prompt:

```text
/claude-api help me configure a customer-managed encryption key with Google Cloud KMS
```